After interviewing warehouse pickers about a handheld scanner, an operations manager has a dozen complaints and cannot tell which ones the pickers really care about. The synthesize-research skill in Anthropic's product-management plugin answers with signals of intensity, clues in an interview that show how much an issue matters to the participant. It lists four:

- **Emotional language**: frustration, excitement or resignation.
- **Frequency**: how often the participant encounters the issue.
- **Workarounds**: how much effort they spend working around the problem.
- **Impact**: the consequence when things go wrong.

The manager can check each complaint against these. A picker who sounds resigned about failed scans, meets them every shift, retypes codes by hand and ships wrong items as a result shows all four signals. A passing comment about the scanner's color shows none.